Back from an afternoon of site visits, a civil engineer named Hana wakes her computer and finds Claude Desktop asking for her credentials again. She was in the middle of several conversations and worries that they are gone.

This is the idle timeout. When Claude Desktop is connected to Claude for Government, the session ends after a period of inactivity, and the app then asks the user to sign in again. The length of that period is set by the agency.

Hana selects the **Sign in again** button, and her browser opens. She finishes signing in there, and the app reconnects. Her conversations are still available, because chats stay on her computer when the session ends.